**`g_idle_add` in the Zoom GTK renderer example**

`g_idle_add` is the call that `GtkVideoRenderer` uses to trigger a redraw on the main thread. `GtkVideoRenderer` is the GTK example in the Zoom plugin's Video SDK Linux guide, in Anthropic's knowledge-work-plugins repository. Once a frame has been converted from YUV420 to RGB, the frame callback passes `g_idle_add` a lambda together with the drawing area. The lambda calls `gtk_widget_queue_draw` on that widget and returns `G_SOURCE_REMOVE`.

```cpp
g_idle_add([](gpointer user_data) {
    gtk_widget_queue_draw((GtkWidget*)user_data);
    return G_SOURCE_REMOVE;
}, drawing_area_);
```